**Claude API prompt cache with gaps between calls: does the 1-hour TTL fix everything?**

*Some of my jobs call every ten minutes, others a few times a day. I figured I'd switch them all to the long TTL.*

Only the first group benefits. TTL (time to live) is how long a cached prompt prefix stays available for reuse. Once the gap between calls exceeds five minutes, you have two options: the 1-hour TTL, or a keep-alive that keeps the cached prefix warm between real calls. A ten-minute cadence fits that case well. Jobs that call a few times a day are different, because a 1-hour TTL doesn't reach calls that are hours apart, so switching them over won't produce the cache reads you're hoping for.